`anthropic_access` names the events through which Access Transparency reports to a Claude Platform organization. Whenever someone at Anthropic views your data, an event of this type is delivered to your Compliance API Activity Feed. The feature has boundaries: it does not cover every piece of data in the organization, so events exist only for access that it covers. To learn why a particular view took place, look up the event's reason in the reason codes.